The Claude Science virtual machine is where code runs by default on a Mac or Windows PC. It helps protect the computer by keeping code separate from your other software and from files you haven't added. Unless you raise its limits, it can use up to 4 processor cores and 4 GB of memory, or up to 8 GB if the computer has more than 16 GB. On Intel Macs and Windows on Arm PCs, the default is always 4 GB.